# Design note: the path of an Ask Claude question in Claude for Government

This note is for reviewers who assess what Ask Claude, the question panel in the Claude for Government admin portal, reads and where that data travels.

**What is held back.** Email addresses don't reach Claude. The service substitutes a stand-in for every address, including ones the administrator types, and restores the real address in the displayed answer. The substitution doesn't extend to other typed words: a name, or an address written out in words, is sent unchanged. Claude also doesn't receive tokens, keys, or portal-masked values. Where a setting holds a typed list or free text, Claude gets a quantity such as "2 hosts" in place of the entries.

**Where the request goes.** The question, the conversation up to that point, and the data Claude reads for it go to a model endpoint inside the Claude for Government FedRAMP High boundary. Anthropic picks the model, regardless of which models the deployment's seat tiers allow.

**What the service records.** It notes who asked, when, the kinds of data Claude read, and counts such as tokens used. Questions, answers, and the data itself are neither logged nor kept by the service. What Anthropic keeps from model requests is a separate matter, covered under data storage and retention.

**How a drafted case leaves the boundary.** Claude can draft a support case that includes what it read from the portal, with `[email address]` replacing each address the administrator didn't type. Once the administrator pastes that draft into Anthropic's support chat, it is outside the FedRAMP High boundary.